# Anatomy of a List User Activity response in the Claude API

Organizations on a Claude Enterprise plan can read per-user activity metrics from the Claude API's List User Activity endpoint, `GET /v1/organizations/analytics/users`. The API key that makes the call must have the `read:analytics` scope. The simplest request needs only a version header and a bearer token:

```bash
curl https://api.anthropic.com/v1/organizations/analytics/users \
    -H 'anthropic-version: 2026-10-21' \
    -H "Authorization: Bearer $ANTHROPIC_API_KEY"
```

The response body has two top-level members. The `data` array holds the user activity rows, sorted by email address. The `next_page` member supports cursor-based pagination: it is an opaque string that points to the following page, and it becomes null once no results remain. Because the cursor is opaque, client code should not try to parse it.

Most of a row is organized by product. Separate objects report on each one: `chat_metrics`, `claude_code_metrics`, `cowork_metrics`, `design_metrics`, `office_metrics` and `science_metrics`. A further object, `chat_cowork_unified_metrics`, covers activity recorded while members had Chat and Cowork unified turned on, and it is split into `chat` and `sessions`. The object `claude_tag_metrics`, which describes Claude Tag activity in Slack, is optional. A `user` object identifies the member with `id`, `email_address` and a `type` of `"user"`.

Five counts sit directly on the row instead of inside a product object: `claude_apps_tagged_request_count`, `connector_file_download_count`, `connector_file_upload_count`, `distinct_user_count` and `web_search_count`. A script that wants a member's web search count therefore reads `web_search_count` from the row itself, while a chat message total comes from `chat_metrics.message_count`.